**Finding the right Y, U and V for each pixel of a Zoom frame**

Half resolution in both directions applies to two of the three values needed for each RGB pixel of a Zoom Video SDK frame. U is fetched with `uBuffer[(y/2) * uStride + (x/2)]` and V with `vBuffer[(y/2) * vStride + (x/2)]`, so the row and the column are each halved. Y is the exception and is fetched at full resolution with `yBuffer[y * yStride + x]`. The Zoom plugin's UI Integration Guide for WinForms uses this indexing in its YUV420 to RGB conversion.